**Is there a built-in URL blocklist for browser use?**

*I thought the Claude API screened out dangerous addresses on the server. Can I skip writing URL rules for my Python browser agent?*

No such screening happens. The Claude API doesn't filter the URLs that Claude opens. The beta browser toolset in the Python and TypeScript SDKs doesn't fill that gap by default either: if you give it no URL policy, it checks no URL at all.

A URL policy is a function that you write and pass as `url_policy` in Python or `urlPolicy` in TypeScript. The SDK runs it before a `navigate` call to a URL. Have it refuse every URL that the task doesn't need.